**If I count and then send, haven't I spent two requests from the same quota?**

*I've been halving our throughput estimate because every user message triggers one count and one real call to Claude.*

You can stop halving it. On the Claude API, token counting (`messages/count_tokens`) and message creation have separate, independent rate limits. In your flow, the count is charged against the token counting limit and the real call against the message creation limit, so each limit sees one request per user message. The independence runs both ways: a burst of counting leaves your message capacity untouched, and heavy message traffic takes nothing from your counting allowance. Counting still has its own ceiling, set by usage tier at 5,000, 10,000 or 20,000 requests per minute for Start, Build and Scale.